A coffee roaster's batch-analysis assistant wrote long reports, so the developer asked for fewer words. The next note read "hi RoR → scorch → rej." It was short, and the new hires couldn't decode it.

The assistant runs on Claude Fable 5, and a brevity prompt for that model should say how to be short. It separates readable from concise and ranks readability higher:

```text
Being readable and being concise are different things, and readability matters more.

The way to keep output short is to be selective about what you include (drop details that don't change what the reader would do next), not to compress the writing into fragments, abbreviations, arrow chains like A → B → fails, or jargon.
```

Length comes down through selection. A sensor reading that wouldn't alter what the roaster does next gets dropped. What remains is written out, such as "The temperature rose too fast and scorched the batch."